The bucket policy created by the setup file for Enterprise Frontier Safeguards customer-owned storage on Amazon S3 (beta) does four things. It denies permanent deletes of object versions under `slab/`, refuses requests without TLS, and lets Amazon S3 deliver the inventory reports. It also refuses every IAM role whose name starts with `anthropic-efs-`, apart from this setup's roles. Keep `anthropic-efs-` out of the names and paths of your own roles, including the role that deploys the file.